**Long pauses and cached prompts on the Claude Messages API**

An agent that relies on prompt caching starts a lengthy job on another system, and its application sends nothing further until the job is done. No request is open in that time. If the gap exceeds the cache's lifetime, the next request no longer has the cache. In async tools, that gap is the hold on Claude's `wait` call, and losing the cache is the cost of a hold that lasts too long.